# How to make GitHub enforce reviews on PR Steward's work

PR Steward, the Claude Code agent for open GitHub pull requests, is designed not to approve or merge them. In an Anthropic-hosted environment, however, Anthropic's service does not refuse a merge request and leaves it to GitHub's branch rules. These steps put the enforcement in GitHub.

1. **List the branches to protect.** A PR Steward session is not confined to the pull request's branch. It can push to any branch in that repository that GitHub lets the Claude GitHub App push to. Branch rules control requests only on branches that have rules, so include every branch that matters.

2. **Require reviews.** Use branch protection or rulesets to require the approvals you want before anything merges.

3. **Check the bypass lists.** Keep the Claude GitHub App off the bypass list of each ruleset. If you use a classic branch protection rule, keep the app off the **Allow specified actors to bypass required pull requests** list.

4. **Limit review dismissal.** Anthropic's service allows a session to dismiss a review. Restrict who can do that with branch rules, for example with **Restrict who can dismiss pull request reviews** in a classic branch protection rule.

5. **Compare your rules with the allowed requests.** In an Anthropic-hosted environment, the service lets through requests such as merging, turning on auto-merge, force-pushing, pushing to a branch other than the pull request's, and dismissing a review. For each one, confirm that your branch rules give the result you want on the branches from step 1.